**Q: I'm writing a type definition for what comes back after deleting a file through the Claude API. What fields should it have?**

Model it on the `BetaDeletedFile` object, which is what the Delete File endpoint (`DELETE /v1/files/{file_id}`, part of the beta API reference) returns. The object has two fields.

The first is `id`, a string containing the ID of the deleted file. The second is `type`, which names the kind of object that was deleted. For file deletion, `type` is always `"file_deleted"`, and that value is also its default.

Note one difference when you declare them: `type` is marked optional in the `BetaDeletedFile` schema, while `id` is not. A string literal of `"file_deleted"` fits `type`, since it takes no other value here.